**Troubleshooting: a tool call shows `evaluated_permission: "deny"`**

*Applies to Claude Managed Agents (beta).*

When a tool use event reports `"deny"` in its top-level `evaluated_permission` field, look at the `evaluation` object beside it. That object names the permission policy behind the outcome, and its form separates three causes.

**Cause 1: the `auto` policy judged the call high-risk.** Under `auto`, the server evaluates each call before it runs. A refusal looks like this:

```json
"evaluation": {
  "type": "auto",
  "evaluated_permission": {
    "type": "deny",
    "reason_code": "high_risk"
  }
}
```

The agent has received an error tool result (`is_error` is `true`) that reads `Permission to use {tool_name} has been denied.` The session is still running. Nothing your client sends overrides this denial. What you ask for in `user.message` events counts as intent and can lead the server to allow calls it would otherwise deny, but certain calls are rated high-risk whoever asks.

**Cause 2: `auto` denied the call with no determination.** Here the nested type is `deny` and `reason_code` is `indeterminate`. Check whether the organization has run out of credits or reached a spend limit, which are examples of when this happens. Don't confuse it with `ask` plus `indeterminate`, where the server also reached no determination but paused the call for your approval.

**Cause 3: there is no `evaluation` object at all.** The agent named a tool that is not enabled in the session. The server rejects such a call without consulting any policy, so the event has `evaluated_permission: "deny"` and nothing to describe an evaluation.

When reporting any of these, keep `reason_code` for branching logic and audit records. It is not wording meant for end users to read.